**Fable 5.2 plus browser use on Amazon Bedrock**

*Want Claude Fable 5.2 driving a browser on Amazon Bedrock. Supported?*

Claude Fable 5.2 isn't on the Amazon Bedrock list for the browser use tool (`browser_toolset_20260801`). Through the Messages API there, the supported models are Claude Fable 5.1, Fable 5, Mythos 5.1, Mythos 5, Opus 5.5, Opus 5, Opus 4.8, Sonnet 5.5, Sonnet 5 and Haiku 5.5. Four models that support the tool on the Claude API are absent: Fable 5.2, Mythos 5.2, Opus 5.6 and Sonnet 5.6. Fable 5.1 is the newest Fable on that list. Amazon Bedrock (bedrock-runtime) is a separately listed platform with different models, and its list does include Fable 5.2.